**Q: Opt-in tools only for an MCP server in the Claude API. How?**

Build an allowlist in the `mcp_toolset`, the object in the request's `tools` array that controls one server's tools in the beta MCP connector. It takes two steps. First, `default_config` sets `enabled` to `false`, which shuts off the whole set. Second, `configs` turns the wanted tools back on, keyed by tool name:

```json
{
  "type": "mcp_toolset",
  "mcp_server_name": "google-calendar-mcp",
  "default_config": {"enabled": false},
  "configs": {
    "search_events": {"enabled": true},
    "create_event": {"enabled": true}
  }
}
```

Only `search_events` and `create_event` end up enabled. Whatever else the server exposes stays disabled until it gets its own `"enabled": true` entry in `configs`.